**Excel-specific signals in Office agents traces**

If a user is in the middle of editing a cell in Excel when an Office agents tool tries to write, the trace shows a span event named `office_agent.cell_edit_collision_total`. Cell activity per tool call is another Excel signal: reads, writes and copies are recorded on the `agent.tool_execution` span as `sheet.cells_read`, `sheet.cells_written` and `sheet.cells_copied`. Word, PowerPoint and Outlook spans lack these three attributes. The data goes to a custom OpenTelemetry collector, which Claude Enterprise and direct-provider (Bedrock, Vertex AI, gateway) deployments may configure.